Cyber Verification Program applicants should know about a side effect of Enterprise Frontier Safeguards (EFS, in beta). Linking an internal organization, where staff use Claude, to the organization that carries customers' traffic can rule out some of the program's access levels. Because that link is irreversible, a company that expects to apply for one of those levels should ask its Anthropic account team first.